**Q: I've been told the recommended Zoom RTMS setup sends all media through a single socket. Is that the one to use?**

That describes Unified Mode, which isn't the recommended one. The Zoom plugin's RTMS reference in anthropics/knowledge-work-plugins recommends Split Mode. In Split Mode, the signaling WebSocket handles control, and each media type gets a dedicated WebSocket beside it: one for audio, one for video, one for transcript and one for screen share. The reference lists three advantages: each media type can reconnect independently, reliability is better, and faults are isolated. It reserves Unified Mode for real-time audio+video muxing where sync matters and for small projects wanting a simpler implementation.